**Field formats in `web_search.user_location`**

In the Anthropic Terraform provider's `anthropic_beta_agent` data source, the read-only `user_location` block under `tools.agent_toolset_20260401.configs.web_search` holds the approximate user location for localizing search results. Its `country` field is a two-letter ISO 3166-1 country code, written in uppercase. Its `timezone` field is an IANA timezone identifier, for example "America/Los_Angeles". The other two fields are names: `city` gives a city, and `region` gives a region or state. The provider is in public beta.

```
city      (String)  City name.
country   (String)  Two-letter ISO 3166-1 country code, uppercase.
region    (String)  Region or state name.
timezone  (String)  IANA timezone identifier, e.g. "America/Los_Angeles".
```